**What goes into a request for an environment's queue numbers**

Tomás is writing a thin HTTP wrapper for his logistics company's monitoring service. He needs to know which inputs a function that checks a Claude environment's backlog should accept, and he has been adding guessed arguments just in case.

The list is short. The Claude API's beta Get Queue Statistics endpoint, `GET /v1/environments/{environment_id}/work/stats`, has exactly one path parameter: `environment_id`, a string naming the environment whose work queue is reported. It accepts three headers, each marked optional:

- `anthropic-version`, a string
- `anthropic-beta`, an array of beta values
- `anthropic-workspace-id`, a string

Tomás can therefore give his function one required argument, the environment ID, and let callers supply the headers. Anthropic's example requests set `anthropic-version: 2026-10-21` and `anthropic-beta: managed-agents-2026-04-01`, and the Claude Platform on AWS example also sets `anthropic-workspace-id`.